This 403 body from the Claude Compliance API's organization settings endpoint signals a key that must be replaced, not edited:

```text
Missing required scopes. Got: ['read:compliance_org_settings'] Needed one of: ['read:compliance_org_data', 'read:org_audit']
```

The type is `permission_error`, and it returns on every settings call because the key's single scope is retired. No scope can be added to an existing Compliance Access Key. Move the integration onto a newly created key that includes `read:compliance_org_data`, and remove the previous key only afterward. Keys that had `read:compliance_org_data` all along need no change.